`client.beta.sessions.create()` in the Python SDK accepts an `initial_events` argument alongside the required `agent` and `environment_id`. Placing a `user.message` event there delivers the first message to a Claude Managed Agents session as part of creating it. The event's `content` is a list of blocks, here a single `text` block. `AGENT_ID` and `ENVIRONMENT_ID` hold the IDs of an agent and an environment created beforehand.

```python
session = client.beta.sessions.create(
    agent=AGENT_ID,
    environment_id=ENVIRONMENT_ID,
    initial_events=[
        {"type": "user.message", "content": [{"type": "text", "text": "Review the auth module."}]},
    ],
)
```